**The result of `setMcpServers()` has my server in `added`, yet `errors` says `Blocked by enterprise managed policy`. Should I be debugging the network?**

No, this isn't a connection problem. In the TypeScript Agent SDK's `McpSetServersResult`, an `errors` value that starts with `Blocked by enterprise` means policy refused the server. For the exact text `Blocked by enterprise managed policy`, the server does appear in `added`, and `mcpServerStatus()` shows a `failed` row for it, so what you're seeing is expected. Ask an administrator which policy blocks the server.

This differs from the similar message `Blocked by enterprise policy (allowedMcpServers/deniedMcpServers)`, where the refused server doesn't appear in `added` at all.